**Q: Our MCP prompt asks for a language and then a framework. Once someone has picked Python, how do I get framework suggestions that take that choice into account?**

Pass the earlier answer in `context.arguments`. In the Model Context Protocol (MCP) 2026-07-28 specification, this optional object on `completion/complete` maps already-resolved argument names to their values, and clients should fill it with previous completions when a prompt or URI template has multiple arguments. These params (with the required `_meta` fields omitted for brevity) complete `framework`:

```json
"params": {
  "ref": {"type": "ref/prompt", "name": "code_review"},
  "argument": {"name": "framework", "value": "fla"},
  "context": {"arguments": {"language": "python"}}
}
```

In this example the server answers with the values `["flask"]`.